A backend engineer named Tomasz notices that his gateway sends traffic to a region named in a request header, while his Model Context Protocol (MCP) server acts on the region named in the JSON body. Nothing checks that the two agree.

SEP-2243 (HTTP Header Standardization for Streamable HTTP Transport, created 2026-02-04) assigns that check to his server. Any server that processes the message body, as opposed to simply forwarding it, MUST validate that header values match the corresponding values in the body. A value in the form `=?base64?{Base64EncodedValue}?=` is decoded first and then compared. If any validation fails, the server MUST reject the request with HTTP status `400 Bad Request`.

So when `Mcp-Param-Region: us-west1` arrives with a different region in the arguments, Tomasz's server refuses the call. The proposal is Final and kept as a historical record; the current MCP specification holds the authoritative requirements.